# Test plan for a hand-written message thread loop

Scope: a data-extraction loop that calls the Claude Messages API with message threads (beta, header `message-threads-2026-08-12`), strict tools and server-side `fallbacks`. The loop does not use the SDK's thread helper. It keeps its own history of the conversation, sends continue requests with only the new messages, and sends create requests with the full conversation. Each case feeds the loop a mocked response.

**Case 1: schema failure, not streamed.**
Input: a response with `stop_reason: "schema_enforcement_failed"`.
Expected: the response is not added to the history, and the next request is a create request without it. The test fails if the loop continues and waits for a 404, since the API might not have stored that response.

**Case 2: schema failure, streamed.**
Input: an `error` event on the stream for output that never matched its schema.
Expected: the same as case 1. Teams that later adopt the SDK helper should note that it can keep such a response.

**Case 3: a fallback model wrote the reply.**
Input: `usage.iterations` contains a `fallback_message` entry.
Expected: no continue request, because a thread keeps one model and this response was not stored. The loop sends a create request holding the earlier turns, this response and the next message, with the server-side fallback beta header still present. The SDK helper would do the same.

**Case 4: refusal with fallbacks skipped.**
Input: a refusal on a Claude Opus 5.6 or Claude Sonnet 5.6 thread, with no error. On these two models the API might skip fallback models on a thread.
Expected: to have the fallback models tried, the loop sends the full conversation without `thread`. A variant built on a tool runner turns the runner's thread off.